**How should I divide roles when one agent browses the web and another edits our records?**

*I'm designing a multiagent session on Claude Managed Agents. It has to read webpages and also change records. What should each agent get?*

Use three agents. In Claude Managed Agents (beta), the lead is the agent the session runs. Give it no built-in tools, and name the other two in the `predefined_agents` list of its `subagents`. It reads your message and their replies, and hands each one a task.

The fetcher holds only `web_fetch` and `web_search`, each with `allowed_domains`. It returns short results in a format you request in its system prompt.

The writer holds the tools that write files, run commands or change records, and has no web tools. It works from the lead's task and returns its result.